When, for what, and how much: each result from the beta Usage and Cost Analytics API on Claude Platform answers those questions in a fixed place. The time span appears as a pair of fields, `starting_at` and `ending_at`. The breakdown, meaning all of the dimensions, sits under `group`. The measured numbers have a name that depends on the endpoint. `GET /v1/organizations/analytics/usage` puts them under `usage`, while `GET /v1/organizations/analytics/cost` puts them under `cost`.